**Q: I'm new to building agents with Claude. Old junk piles up in my agent's conversation. Is there an API feature that cleans it out?**

Yes, it's called context editing, a beta feature of the Claude API enabled with `betas=["context-management-2025-06-27"]` and configured through the `context_management` parameter. It prunes stale content, such as a large tool result the agent has finished with, that would otherwise linger through the rest of the loop. Two edits do the clearing. `clear_tool_uses` removes older tool results and leaves a short placeholder in their place. `clear_thinking` removes thinking blocks from prior turns. One cost to plan for: every clear invalidates the prompt cache from the edited point forward, so clears should stay infrequent.